Wei runs an online shop built with Next.js on the front, Express behind it, Prisma for data and Stripe for payments. He wants to know how each piece would shape advice about his Claude Code setup.

The `claude-automation-recommender` skill, from the claude-code-setup plugin in Anthropic's anthropics/claude-plugins-official repository, maps each indicator to a kind of recommendation. Language and framework inform hooks (automatic actions on tool events) and MCP servers (external tool integrations). A frontend stack of React, Vue, Angular or Next.js informs Playwright MCP and frontend skills. A backend on Express, FastAPI or Django informs API documentation tools. Prisma, Supabase, Convex or raw SQL informs database or backend MCP servers. External APIs, namely Stripe, OpenAI or AWS SDKs, inform context7 MCP for docs.

Wei's shop matches the frontend row through Next.js, the backend row through Express, the database row through Prisma and the external API row through Stripe.